# Review comments on a history normalizer for the Claude API

The pull request adds a function that cleans up stored messages before they are replayed. The application uses preserved thinking, so the Claude API's prefix check will verify that the conversation ahead of each `thinking` block is unchanged.

**"Wrap string content in a single text block."** Approved. A plain string and one text block with the same text compare as equal.

**"Strip text blocks and drop blank ones."** Approved. Leading and trailing whitespace is ignored, and so are whitespace-only text blocks.

**"Delete the longest thinking block when over budget."** Changes requested. Thinking may be left out oldest first from the start, from the end, or entirely, and what remains has to be one unbroken run of the original sequence. The longest block can sit anywhere. Please also exempt an assistant turn whose `tool_use` has not yet received its `tool_result`, since that turn should keep its thinking.

**"Count thinking blocks one by one when trimming."** Changes requested. Blocks that are directly adjacent within a turn, with nothing else between them, are checked as a unit and must be kept or omitted together. A clean run of `prefix_diff.py`, the migration workflow's diff script, is no evidence here, because it does not test this rule. Add a unit test.

**"Special case for turns containing a `fallback` block."** Approved with one fix. Omitting `thinking`, `redacted_thinking`, client-side `tool_use` and unpaired `server_tool_use` blocks ahead of the final `fallback` block is expected and compatible with the check. The omission has to begin with the first resend of that turn. The patch also moves the `fallback` block to the end of the turn; leave it where it appeared.